**Do I need to switch on prompt caching for Claude Code on Claude Platform on AWS?**

*Which flag enables caching? Also, can cached prompts last longer?*

No flag is needed for the first part: prompt caching is on automatically when Claude Code runs on Claude Platform on AWS. The default TTL (time to live, meaning how long a cache entry lasts) is 5 minutes.

For a longer lifetime, request the 1-hour TTL with an environment variable:

```bash
export ENABLE_PROMPT_CACHING_1H=1
```

That choice affects cost, because the API charges a higher rate for 1-hour cache writes. Look at the prompt caching pricing for the rates before you turn it on, and leave the variable unset if the 5-minute default suits you.